**`Authorization: Bearer <key>` in Anthropic SDK releases**

`Authorization: Bearer <key>` is the authentication form used by those Anthropic SDK releases that send `anthropic-version: 2026-10-21`. The API key follows the word `Bearer` in the header value. It is one of two accepted forms: Claude Managed Agents endpoints (beta) also take the key in an `x-api-key` header. Either way, these endpoints still need `anthropic-version` and `anthropic-beta`.

```
anthropic-version: 2026-10-21
Authorization: Bearer <key>
```